A wedding florist spends most of her day away from a desk, and by evening her inbox is full of unanswered emails and appointments she still has to book. She wants something that keeps working after she puts her phone away.

Claude Duet is Anthropic's proactive agent for this kind of work. It does tasks on a cloud-based computer, or on the user's own computer if the user allows that. It can use all the apps and services the person has chosen to connect to Claude, so the florist's choice of connections determines which apps it can use. Claude Duet runs continuously, even after she closes the app. While she is away, it can read her inbox, draft replies, book things and run routines.